An end customer's own Cloud Storage bucket can be set per region for Claude on Google Cloud's Agent Platform. Once one region or more has a bucket, the Claude API's beta Google-managed data controls report the control as `enabled`, list the configured buckets by region code in `buckets`, and list region states in `status`. Regions without a bucket do not appear in `buckets`, and regions the organization is not offered may be missing from `status`. With no buckets, the control is `disabled`. The field that carries all of this is `storage`.